**Quick rundown of the HashiCorp Vault auth options for self-hosted Managed Agents?**

A self-hosted Claude Managed Agents server with a `secret_store` of `type: hashicorp_vault` offers three login methods, and you set exactly one:

* **`approle`** fits Docker Compose, a host, or the server Helm chart.
* **`kubernetes`** is only for a Kubernetes install of your own in which the server pod has a service account token. The Helm chart's server pods have none, so the method doesn't work there.
* **`token_file`** covers any other Vault login method. Vault Agent runs beside the server and writes its token to the file that you name.

With `token_file`, the block looks like this:

```yaml
secret_store:
  type: hashicorp_vault
  address: https://vault.internal:8200
  prefix: cma-server/prod/
  token_file: /run/vault/token
```